**After one Claude Security scan in GitHub Actions, our SARIF upload had nothing to send to code scanning. My guess is that the action held the report back on purpose so old alerts wouldn't close. Am I reading that correctly?**

That matches how the action is designed. A GitHub code scanning alert can close simply because a later scan did not report it again. For that reason, after some scans whose own records show a gap, the Claude Security GitHub Action gives no report to the two steps that find `CLAUDE-SECURITY-RESULTS.sarif` and upload it with `github/codeql-action/upload-sarif@v4`. To confirm that this is what happened in your run, read the job's log, which says why.